A client for Claude Managed Agents (beta) has to reconnect to a stream without losing events, apply the queued/processed gate based on `processed_at`, deal with interrupts, avoid file-mount pitfalls and handle credentials. Before that come the basics of persistent agents, sessions, event streaming and tool confirmations. Platform support matters as well, since where Managed Agents is unsupported the alternative is the Messages API with tool use. Claude gets guidance on each of these topics from the `claude-api` skill.